The getting-started skill is one of two skills in Google Tag Manager by Markifact, a plugin for Claude made by Markifact. It teaches how to use the Markifact plugin to discover and run marketing operations, to select connections and accounts, and to work with files. Its description in the claude.com marketplace states when it applies: "Use for onboarding or guidance on the plugin's workflow."